# How to investigate a gateway that Claude can't use

These steps are for a gateway or API that Claude Tag calls through federated agent access, when Claude reports HTTP 502 with the reason `upstream request failed`. The message says that Claude received no answer from the host: the connection couldn't be made, or it closed or timed out before a valid response arrived.

1. **Hold off on the retry if the request writes data.** It may have reached your service even though Claude heard nothing back. Search your logs for it first.
2. **Check name resolution.** The host name must resolve in public DNS, and the result must be a public IP address.
3. **Inspect the TLS certificate.** It needs to be unexpired, to match the host name, and to come from a public certificate authority.
4. **Confirm the service is up** and that it accepts traffic from Anthropic.

Your logs may instead show a different problem: Claude's requests do arrive, but without a token. That points to Claude Tag's allowed domains. An allowed domain entry lets requests go to a host but attaches no credential. If an entry also covers the federated connection's host, whether by name, through a wildcard, or as a `*` entry, Agent Proxy, which puts the connection's credential on Claude's requests, can use the entry instead of the connection. With AWS or Google Cloud, the same problem appears as a refusal for lacking valid credentials. The symptom can be partial: `POST` requests to a host can keep working while `GET` requests to it fail.